Connecting an app's own account through Zapier's MCP server relies on two tools that `docs.zapier.com/mcp/how-tools-work.md` does not document, as `use-zapier.md` in the build-connector skill of Anthropic's Small Business plugin points out. Adding a new account, setting the default connection for the app, or doing both is handled by `manage_zapier_connections`. Seeing which accounts the owner has connected for that app is handled by `list_zapier_connections`.